**Q: I assumed "control" in the Anthropic Rust SDK's CLA just means owning a majority of the shares. Right?**

Not quite. The Individual Contributor License Agreement (CLA) v2.2 for the Anthropic SDK for Rust gives three alternative meanings of "control," and any one suffices. The first is the power, direct or indirect, to cause the direction or management of the entity, whether by contract or otherwise. The second is ownership of fifty percent (50%) or more of the outstanding shares, so exactly half already qualifies. The third is beneficial ownership of the entity. The definition matters because entities that control, are controlled by, or are under common control with a contributing entity are considered a single Contributor along with it.